When a Claude Enterprise MCP tunnel drops its connection shortly after a credential's expiry time, the behavior matches an expired connect token. The tunnel client in the tunnel stack picks up this token at startup and stays connected only until soon after it expires. To keep the tunnel up, switch each install to a fresh connect token, then have an Owner revoke the previous one as the later step.